**Custom MCP server built in Tines: what can I hook up to it, and can clients outside Tines reach it?**

Yes, outside clients can reach what you connect. The Tines listing in the Claude marketplace names three things that you can connect: templates, send-to-story workflows and custom tools. It says you can then make them accessible to external MCP clients, meaning clients that sit outside Tines itself. The listing pairs this with its description of building custom MCP servers securely in Tines, so the connected templates, workflows and tools are what such a server offers to those external clients.